**Refusing a tool call when a mod's decision hook breaks**

An error or a timeout in a Claude Code mod's decision hook doesn't block anything on its own: the tool call simply falls back to whatever Claude Code would decide if the mod weren't there. To make such a failure end in refusal, return `{ decision: 'deny', reason: 'the reason' }` from a `.catch` handler added to the mod's `tool.check` hook.